**Q: Who turns on Workload Identity Federation for the Claude API, and where? I assumed it was just config in my GitHub Actions workflow.**

The setup belongs to an organization admin, who does it in the Claude Console (`platform.claude.com`). If you aren't an admin of your organization, you need one involved.

Workload Identity Federation (WIF) lets CI jobs, servers, and clusters call the Claude API with short-lived tokens. It relies on an identity provider, the service that gives a workload a signed token saying what it is. The admin follows the guide for whichever identity provider you use. For your case, that is "Use WIF with GitHub Actions." Teams on a different provider follow the guide written for that provider.